`useZoom` is the hook from `@zoom/meetingsdk-react-native` that the Zoom plugin's Provider Hook Pattern example uses to hand a component the SDK wrapper. The component stores the result as `zoom`, and methods such as `zoom.joinMeeting`, `zoom.startMeeting` and `zoom.cleanup` are called on it.

```tsx
function MeetingActions() {
  const zoom = useZoom();
  // zoom.joinMeeting / zoom.startMeeting / zoom.cleanup
}
```

The example carries one warning: "Do not call wrapper methods before provider initialization is complete." The provider in question is `ZoomSDKProvider`, imported from the same package.